Slot inventory is a step before Canva generation in the worked example of the social-content-engine skill, from Anthropic's small-business plugin. Claude compares a template's image slots with the photos supplied. In the example, the before-and-after template has two slots, `Before_Image` and `After_Image`, but the owner of the sample company Okonkwo Mechanical sent only `kirby_after.jpg`. Claude asks him either to send the before photo or to switch to a single-image template. Skipping the check would have left a stock landscape in the second slot and a post that looked finished.